**Any real numbers on how much of a small agent's output goes to thinking?**

One data point comes from Anthropic's inventory agent, a Claude API Python program with a single record-lookup tool and adaptive thinking. A run on Claude Opus 5.5 printed these per-turn totals:

```text
> Will product MUG-7 sell out before a reorder lands?
Turn: 595 output tokens, 99 for thinking
> How about MUG-9? Can both share one order?
Turn: 733 output tokens, 148 for thinking
```

The first question used 595 output tokens, 99 of which were thinking. The follow-up used 733, with 148 for thinking. Each figure sums all the requests in that turn, and thinking is included in the output total. These counts are from a single run, so measure your own agent through `usage`.